**Before and after: a launch script for a Java program that calls the Claude API**

A nightly tagging program is built on the Anthropic Java SDK and runs fully asynchronously. Its client comes from one line:

```java
AnthropicClientAsync client = AnthropicOkHttpClientAsync.fromEnv();
```

`AnthropicClientAsync` accepts the same options as the synchronous client. The difference is in what comes back: most of its methods return a `CompletableFuture`, and the program calls `client.messages().create(params)` directly, without an `async()` step. Because `fromEnv()` takes its settings from outside the code, the launch script decides how the program authenticates.

*Before:*

```bash
java -Danthropic.apiKey="$KEY" -jar tagger.jar
```

The shell expands `$KEY` into the command line, and other users of the same computer might be able to read a command line. A credential set outside the code belongs in its environment variable.

*After:*

```bash
export ANTHROPIC_API_KEY="$KEY"
java -jar tagger.jar
```

The `-D` flag has to be deleted, not merely supplemented. If `anthropic.apiKey` and `ANTHROPIC_API_KEY` are both present, the SDK uses the system property, so a stale flag would hide the new variable.

The same naming pattern covers all three settings for the credential and the base URL:

| Environment variable | System property | Builder method |
| --- | --- | --- |
| `ANTHROPIC_API_KEY` | `anthropic.apiKey` | `apiKey()` |
| `ANTHROPIC_AUTH_TOKEN` | `anthropic.authToken` | `authToken()` |
| `ANTHROPIC_BASE_URL` | `anthropic.baseUrl` | `baseUrl()` |

A program that authenticates with an access token would export `ANTHROPIC_AUTH_TOKEN` in the same way. The script leaves the base URL unset, since that setting is the only one of the three with a default: `"https://api.anthropic.com"`.